# Troubleshooting: a Managed Agents session with `initial_events` is rejected

**Symptom.** A request to create a Claude Managed Agents session (`/v1/sessions`) fails when it includes `initial_events`, the array of events delivered at creation, and no session exists afterward.

**Why nothing was created.** The list is validated as a unit. One failing event rejects the entire request, so the valid events are not kept and there is no partial session. Correct the list and send the create request again.

**Check the event types.** A session accepts two types here, `user.message` and `user.define_outcome`, and at most 50 events in total. These types are refused:

| Event type | Reason |
|---|---|
| `user.tool_confirmation`, `user.tool_result`, `user.custom_tool_result` | They are tool-result events, and no agent turn exists yet. |
| `user.interrupt` | No turn is under way to be stopped. |
| `system.message` | A scheduled deployment's `initial_events` takes it, but a session's does not. |

If the list was copied from a scheduled deployment, look for a `system.message` entry first.

**Check the status code.**

| Status | Cause |
|---|---|
| 400 | The list has two or more `user.define_outcome` events. |
| 400 | A `user.define_outcome` has no `rubric`. |
| 400 | File-sourced `document` content blocks number more than 100. |
| 413 | The request body is larger than 32 MB. |

The document limit is counted over the whole list. Three `user.message` events with 40 file-sourced documents each add up to 120 blocks and return 400, so spreading documents over more seeded messages does not get around the limit.